Building a thread's stream URL in Claude Managed Agents (beta) by copying the shape of the session stream gives the wrong result. The session stream ends in `/events/stream`, a suffix used only at session level, and attaching it to a thread yields `/threads/{tid}/events/stream`, which is not an endpoint. Live events for a single thread come from the shorter form, `GET /v1/sessions/{sid}/threads/{tid}/stream`. That endpoint is beta-gated and needs the managed-agents beta header.